Most of a ski-resort operations suite was written around Claude models with 4.x version numbers. Now the team wants its snowmaking agent to answer staff while long pump-scheduling runs finish, and asks whether any 4.x model qualifies.

The feature for this is async tools in Claude Managed Agents (beta), which let the agent work and respond while its tool calls run. Claude Opus 4.8 is the only 4.x model listed for it. It appears on the Claude API, Claude Models on Google Cloud (Anthropic managed), and Claude Platform on AWS. Every other listed model has a version number of 5 or higher, such as Claude Sonnet 5 or Claude Haiku 5.5.

The team can choose Claude Opus 4.8 or move to a listed newer model. Either way, it sends the beta header `managed-agents-2026-04-01` and sets `async_tools` to `{"type": "enabled"}` at session creation.